Claude Duet, the research preview of Claude that works in the apps you've connected, is designed to show you what it's about to do and wait for your approval before four kinds of action: sending a message, making a payment, signing a document, or deleting anything. If you can't approve right away, it finishes the rest of the task and brings the approval back to you later.